`server-side-fallback-2026-07-01` is the beta header for server-side refusal fallback on the Claude API, the feature that hands a refused request to another model. The header is one of three pieces that a Claude Fable 5.2 (`claude-fable-5-2`) request needs together. The other two are the `fallbacks` parameter, naming `claude-opus-4-8`, and use of the beta messages call. In the Anthropic PHP SDK the three look like this:

```php
$message = $client->beta->messages->create(
    model: 'claude-fable-5-2',
    maxTokens: 16000,
    messages: [['role' => 'user', 'content' => 'Outline a release checklist.']],
    fallbacks: [['model' => 'claude-opus-4-8']],
    betas: ['server-side-fallback-2026-07-01'],
);
```